**Q: What's the real difference between read and write for a Claude connector? New to this.**

Read lets Claude look, and write lets Claude alter. A connector gives Claude access to another application, and in Claude Enterprise that access comes at two levels with different amounts of risk. With read access, the lower-risk level, Claude can see the system: it can fetch a doc, search a tracker or read a dashboard. With write access, Claude can file a ticket, edit a page or create a new entry. It does so acting as the member, and it can change or overwrite information already in the connected application, which is why write is the riskier level.